Assembling a pitch book, a deck coordinator needs to know whether a new company slide will match the page size of the rest of the book and what it will look like. The strip profile produced by the `/one-pager` command, in the Investment Banking plugin of Anthropic's anthropics/financial-services repository, has fixed format rules. The slide uses a 4:3 aspect ratio, measuring 10" x 7.5". It applies the brand colors of the company, and it includes accent bars on the section headers.

Two of these rules are checked again before delivery: the command's quality checklist includes "Company brand colors applied" and "Accent bars on all section headers." The coordinator can compare the 10" x 7.5" size against the rest of the book before inserting the slide.